When a Claude account has been suspended, Claude Code finds out at one of two moments. Renewing a saved login produces wording that says the account `can't use Claude Code`, while a browser sign-in that reports the suspension produces `can't sign in to Claude Code`. In both cases the user can read about the hold or file an appeal at https://claude.ai/restricted. Both messages open with the same words: `Your account is on hold`.